`builtinBrowserClientCertificateHosts` became the condition for sending client certificates in a breaking change in Claude Desktop v5.11492.0 (2026-11-12). From that version, the built-in browser and preview panes sent a client certificate only to sites on this list. In a third-party (3P) deployment with `builtinBrowserEnabled` on, a site that requires a certificate stops loading in those panes until it is listed. The change did not affect gateway connections or connector connections.